**I need a green/yellow/grey badge for each dynamic workflow run. What should drive it?**

Three status events map onto those colors. Claude Managed Agents (beta) reports the state of a dynamic workflow run, a job the session's agent starts, on the primary thread's stream: `workflow_run.status_running` means it is executing, `workflow_run.status_idle` means it was paused, and `workflow_run.status_ended` means it is over.

The running and idle events identify the run by `workflow_run_id`, so key your badges on that value. The ended event carries the same id and adds `result`, whose `type` is `completed`, `error` or `stopped`. It is always the run's last status event. Around an interrupt, the idle and running events might not be sent, so a badge can lag behind the run's real state.